Noor highlights lines with the mouse as she reads, a habit from years of code review. In Claude Code's fullscreen rendering, the commit hash she copied a minute earlier keeps getting replaced by whatever she last highlighted.

The cause is the global config key `copyOnSelect`, a Boolean that defaults to `true`. It copies text to the clipboard automatically once a mouse selection is finished in fullscreen rendering or agent view. Set to `false`, selecting leaves the clipboard unchanged, and Noor copies a selection with a keyboard shortcut instead.

She can switch it in `/config`, where it is listed as **Copy on select** while fullscreen rendering is on, or add it to `~/.claude.json`:

```json
{
  "copyOnSelect": false
}
```

Claude Code ignores this key in `settings.json`.